If a JWT from one customer's agent names the account `acme-prod`, and that account belongs to a different customer than the one `iss` identifies, the authorization server must not issue a token. Once a server relies on account identifiers, it also refuses a JWT that has none, and it issues each token for the account named. In Claude Managed Agents workload authorization grants, a beta feature available by request, this identifier is `aud_tenant`.